While building a connector that lets an AI assistant use his company's inventory system, a backend developer wonders whether he may include usage tips in it, and how detailed they ought to be.

The connector is an MCP server, built on the Model Context Protocol that links Claude to external tools. Anthropic's article "Extending Claude's capabilities with skills and MCP servers" (December 2025) says MCP servers may contain instructions in the form of tool usage hints and prompts for common tasks. The advantage is that tool-specific knowledge stays close to the tool.

Anthropic attaches a condition: these instructions should be kept generic by design. They should cover how to use the server and its tools correctly. Guidance tied to one team's particular process belongs in a skill, the instructions that teach Claude a given workflow.